`.await?` appears three times in the streaming pattern of the Claude API Rust SDK, once for each step that is both asynchronous and fallible. The first use opens the stream with `create_stream(params).accumulate()`. The second fetches each event with `try_next()`. The third gets the complete message with `final_message()`. After the stream has started, the SDK does not retry it.

```rust
let mut stream = client.messages().create_stream(params).accumulate().await?; // 1
while let Some(event) = stream.try_next().await? { // 2
    if let Some(text) = event.text_delta() {
        print!("{text}");
    }
}
let message = stream.final_message().await?; // 3
```